**Remote Streamable HTTP as the default path**

Remote Streamable HTTP is the deployment path that the `build-mcp-server` skill, from the `mcp-server-dev` plugin, defaults to for any Model Context Protocol (MCP) server wrapping a cloud API. It has three advantages. There is zero install friction, a single deployment serves all users, and OAuth flows work properly because the server can handle redirects and token storage.